**Timeline of a Zoom User Authorization**

The stages below trace a Zoom app that uses the User flow (`authorization_code`), with time limits and error meanings taken from the zoom-oauth skill in the partner-built Zoom plugin (anthropics/knowledge-work-plugins).

**Before authorization.** Some Zoom accounts require a Marketplace admin to pre-approve an app before users may authorize it, and users can request that from their admin. If the app is account-level, with admin scopes, appropriate role permissions are required as well.

**The first 5 minutes.** The app receives an authorization code, which it exchanges for tokens. The code expires in 5 minutes. After that Zoom returns error 4733, and the flow must be restarted. An invalid code yields 4734 and has to be regenerated.

**After 1 hour.** The access token expires. This limit holds for all four Zoom flows, but renewal differs. The User flow and the Device flow (`urn:ietf:params:oauth:grant-type:device_code`) use a `refresh_token`. The Account or S2S flow (`account_credentials`) and the Client or chatbot flow (`client_credentials`) simply request a new token.

**At 90 days.** This is the expiry of the `refresh_token` in the User and Device flows.

**At no fixed time.** Three errors come from changes in state. Error 4711, refresh token invalid, indicates that the token's scopes do not match the client's scopes. Error 4735, owner of token does not exist, follows the user's removal from the account and is handled by re-authorizing. Error 4741 reports a revoked token, and the app should use the most recent token from the latest authorization.